A developer running a recipe-suggestion app on the Claude API is preparing a spreadsheet that shows what each completed meal plan costs. She fills in the per-token prices and the cache discount from what she remembers reading months ago.

Those cells should be filled from two live Anthropic pages. The Pricing page lists per-model rates and multipliers, including the cache read price, which differs by model. The Cost Optimization page gives current measured expectations for cost-saving techniques and the recommendation for which model to start with. She fetches both before writing any dollar amount, multiplier or published figure into her report or code. She notes which pages she fetched and when, and cites the page beside each figure.

Remembered numbers don't count as a source for any model. If nothing better can be obtained and a number is still wanted, it carries the label "unverified - from memory" everywhere it appears.